**Q: I set `CLAUDE_CODE_DISABLE_TERMINAL_TITLE=1` a while ago. That's only about tab titles, so it can't be why Claude Code's session status is missing in my terminal, can it?**

It can. The variable reaches further than its name suggests. When `CLAUDE_CODE_DISABLE_TERMINAL_TITLE` is `1`, Claude Code skips the check for OSC 7501 support and reports no status. OSC 7501, the Program Status Protocol, is how a supporting terminal learns whether a session is working, waiting on you, or done, so the indicator stays empty. Unset the variable to get status reporting back. If that doesn't solve it, confirm with `claude --version` that you run v2.1.295 or later, and that the session was started outside tmux.